**Porting the unthreaded fallback between languages**

Teams that move a message-thread agent (Claude API beta) to another SDK need new spellings for the helper setting that drops `thread` when a 404 persists after a replay. Go pairs `UnsupportedRequestBehavior` with `BetaMessageThreadUnsupportedRequestBehaviorContinueUnthreaded`. C# pairs `UnsupportedRequestBehavior` with `ContinueUnthreaded`, and Java pairs `unsupportedRequestBehavior` with `CONTINUE_UNTHREADED`. TypeScript and PHP share Java's option name, while Ruby writes the value as `:continue_unthreaded`. All are forms of the SDK thread helper's `unsupported_request_behavior` set to `continue_unthreaded`.